Stray quotation marks keep turning up in the shell variables of a moving-company quote tool. The developer strips them with `tr -d '"'` after every `ant` command that extracts a field.

The `ant` CLI for the Claude API handles this with `--raw-output`, which prints a transformed value without quotes. It pairs with `--transform` on successful results, as in `--transform id` for IDs or `--transform 'content.0.text'` for the text of a message's first block. It works equally with `--transform-error` on error responses:

```bash
ant beta:agents list --transform id --raw-output

ant beta:agents retrieve --agent-id agent_011CZZVDfwpymJkThABEftc3 \
  --transform-error error.message --raw-output
```

Since no agent has the ID in the second command, its output is the 404 request line followed by the unquoted message:

```text
GET "https://api.anthropic.com/v1/agents/agent_011CZZVDfwpymJkThABEftc3": 404 Not Found
Agent not found.
```